**Paddle MCP server: how it is hosted**

The Paddle MCP (Model Context Protocol) server, described in the Paddle plugin listing on the Claude marketplace, is a remote, hosted MCP server. An agent connects to it over HTTPS. Once that connection is made, the listing says, the agent can carry out Paddle tasks such as investigating failed payments, generating reports, processing subscription changes, and configuring webhooks.